Pulling per-user Claude Code numbers works differently on the two claude.ai organization plans. On Teams, export the spend report CSV, which gives token usage and estimated spend for each user and each model. On Enterprise, per-user usage and cost reports spanning Claude surfaces, including Claude Code, come from the Enterprise Analytics API. Enabling that API and creating its key are tasks for a Primary Owner.